Slower responses than planned from a Claude Sonnet 4.6 code generator may trace back to a missing field. A Messages API request that names no token-spending level gets `high`, a setting intended for complex reasoning and for tasks that put quality ahead of speed and cost. Most applications, among them code generation and workflows with heavy tool use, are better matched by `medium`, the recommended level. Choosing it takes an explicit value for the effort parameter, `output_config.effort`.